Skill and plugin scanning is a security feature of Claude, available on Enterprise plans. It automatically checks third-party skills and plugins for malicious content at the moment someone uploads or edits them, and the check happens before they can run in the organization. The feature exists because skills and plugins can come from outside the organization, and a file that appears helpful could be designed to quietly misuse the access it is given.